Before launching a recipe-translation service, a developer wants proof that her Okta sign-in to the Claude API works from end to end. Her test output shows two different values, both labeled `access_token`, and she cannot tell whether Anthropic actually issued anything.

Workload Identity Federation involves two tokens. Okta's `/v1/token` endpoint returns an `access_token` that is a signed JWT, and the workload exchanges that JWT with Anthropic for a short-lived access token. A successful exchange returns an Anthropic `access_token` that starts with `sk-ant-oat01-`, along with an `expires_in` value measured in seconds.

Her check can therefore inspect the exchange response for two things: the `sk-ant-oat01-` prefix on `access_token`, and the presence of `expires_in`. When both are there, the Okta JWT was exchanged successfully, and she should read `expires_in` as seconds.